Staff at a code-review SaaS have frozen a trial workspace owner's account for reselling access. The developer wants one call that records the freeze with Anthropic and strips the trial label.

The customer has a Claude Platform user profile, a record identified by a `uprof_` ID stored at creation. The Python SDK's update method handles both changes:

```python
import anthropic

client = anthropic.Anthropic()

profile = client.user_profiles.update(
    profile_id,
    external_user_details={"account_status": "suspended"},
    metadata={"trial_cohort": ""},
)

print(profile)
```

`account_status` records the company's own decision, and `"suspended"` replaces the stored value. The empty string deletes the `trial_cohort` metadata key, because `metadata` merges key by key. Fields that aren't sent remain unchanged. The client must use the credentials that created the profile.